Kwame wants to prototype a new kind of tool label for MCP and hoped the community group on the topic would ship SDK support he could install. He joined expecting a roadmap of library releases and found discussion instead.

That reflects the group's scope. For the MCP Tool Annotations Interest Group, implementation work, meaning building SDK features or reference implementations, is listed as out of scope and is not its primary purpose. The group focuses on evaluating tool annotations, gathering use cases and writing recommendations. There is an outlet for hands-on work, however: implementation may be explored in the group's experimental repository at github.com/modelcontextprotocol/experimental-ext-tool-annotations. Kwame can look to that repository for a place to try out his prototype, while keeping in mind that changes to the Model Context Protocol specification itself come through the SEP process.